Jun sits down at his Mac, starts Claude Code and gets an API key error, although the same setup worked yesterday. His first thought is that the key was revoked, and he begins drafting a message to his admin asking for a new one.

Before he sends it, he should consider the macOS keychain. A locked keychain can be behind API key errors in Claude Code on macOS, and Claude Code 2.0.30 (October 30, 2025) added a hint for exactly that case. When an API key error occurs on macOS with a locked keychain, the hint suggests running:

```
security unlock-keychain
```

Jun runs that command in his terminal and tries Claude Code again. The hint applies to macOS with a locked keychain only, and versions before 2.0.30 did not show it.